### What is a "rep" for?

**Asker:** New here. The eval runner for our Claude API summarizer has a reps setting, and everyone leaves it at 1 to save money. Does it matter?

**Answer:** It does. A rep is one trial of a case, and a single rep gives you a point estimate with no error bar. Scores shift from run to run, and the size of that shift, the run-to-run spread, decides what you can conclude: a difference between two variants that is smaller than the spread is not meaningful. You can only see the spread by running multiple reps. That is why an eval runner must support reps, and why the numbers it reports must carry intervals instead of standing alone.